A ticketing company runs services in four languages. A developer has a working C# prototype that creates agents on Amazon Bedrock through `client.Beta.Agents`, and he now ports it to Go, Java and PHP. He assumes the path translates word for word, which holds for only one of the three.

With Claude Managed Agents on Amazon Bedrock (beta), the Go and Java SDKs add a Bedrock level to the path, and C# and PHP do not:

| Language | Agents | Sessions | Memory stores |
| --- | --- | --- | --- |
| Go | `client.Beta.Bedrock.Agents` | `client.Beta.Bedrock.Sessions` | `client.Beta.Bedrock.MemoryStores` |
| Java | `client.beta().bedrock().agents()` | `client.beta().bedrock().sessions()` | `client.beta().bedrock().memoryStores()` |
| C# | `client.Beta.Agents` | `client.Beta.Sessions` | `client.Beta.MemoryStores` |
| PHP | `$client->beta->agents` | `$client->beta->sessions` | `$client->beta->memoryStores` |

He should use these paths on Amazon Bedrock even when general Claude Managed Agents guides, which describe the Claude API, print other names.